The editor of a trade magazine pastes the company's house style into every channel's guidance for Claude, then appends notes for that desk, and she is running out of room. Claude Tag's `instructions` setting holds at most 8,192 characters, counted after leading and trailing white space is trimmed. The duplication is avoidable because instructions add up: the text from every settings level that sets them is joined, broadest first. With the house style stored on the Slack workspace, the channel needs only its own notes, sent through the beta Claude API endpoint `POST /v1/organizations/claude_tag/slack_channels`:

```json
{
  "slack": {"channel_id": "C0456EFGH", "workspace_id": "T0123ABCD"},
  "settings": {"instructions": "Keep suggested headlines short."}
}
```

Null or blank text clears the channel's instructions.